**Interception CA and serving CA for the self-hosted Agent Proxy**

The interception CA and the serving CA are the two certificate authorities (CAs) that Claude Code's self-hosted Agent Proxy requires. The proxy, in public beta, is the service through which sessions on self-hosted runners reach allowed hosts. Both CAs must be newly created and used by the proxy alone. A corporate root CA or a corporate intermediate CA must not fill either role. In the standard Linux VM setup, the serving CA signs the proxy's listener certificate, and runners are configured to trust the proxy's CAs.